Developers at a logistics company ask their admin to loosen the setting for Teams posts. The admin assumes each person would still get a say before anything is posted, and wants to be sure before changing it.

That assumption doesn't hold everywhere. Claude's Microsoft 365 connector has write tools for sending email and Teams messages, changing calendar events and setting automatic replies. When an admin sets one of these tools to Always allow, Claude may use it without asking anyone first in two settings: "Automatically approve" mode, and some scheduled tasks. Examples of such tasks are a cloud scheduled task set to "Automatically approve" and a Claude Code routine.

So a Claude Code routine that summarizes overnight builds could post in a Teams channel with no confirmation from any person. The admin should choose Always allow for a tool only where unattended use in those settings is acceptable.